The main contact at a client of a retail-shelf auditing service is a junior analyst. He is eager to fill in the application for no data retention himself, though he isn't sure his company has ever used Anthropic directly.

On Claude Platform, the vendor creates an enrollment link for the end customer's user profile, but only an admin of that customer's Anthropic organization can apply for zero data retention (ZDR) from it. Unless the analyst is such an admin, the link needs to reach someone who is. If the client has no organization, it creates one from the link. Should it turn out that Anthropic already approved the client, it links the user profile and doesn't apply again. Before creating the link, the vendor sends Anthropic's guide on applying from a vendor's link so the client can gather what's asked.